**Q: My MCP server is written in Python with fastmcp. How do I get a tool to stop and ask the user to confirm, without breaking on clients that can't do that?**

Use elicitation through the tool's `Context`, as the `build-mcp-server` skill in Anthropic's `mcp-server-dev` plugin shows. Elicitation has the client present a native form mid-call. Call `await ctx.elicit(...)` with the message and `response_type=bool` inside a `try` block, proceed only if `result.action == "accept"` and `result.data` is true, and catch `CapabilityNotSupported` from `fastmcp.exceptions` for the fallback.

```python
from fastmcp import Context
from fastmcp.exceptions import CapabilityNotSupported

@mcp.tool
async def delete_all(ctx: Context) -> str:
    try:
        result = await ctx.elicit("Delete all items? This cannot be undone.", response_type=bool)
        if result.action == "accept" and result.data:
            await do_delete()
            return "Deleted."
        return "Cancelled."
    except CapabilityNotSupported:
        return "Confirmation required. Ask the user to confirm deletion, then retry."
```